Forty minutes is the idle timeout that the example Zoom Video SDK bot for Linux requests, and the field next to it has an unusual spelling, "Mutli" rather than "Multi":

```cpp
session_context.sessionIdleTimeoutMins = 40;
session_context.autoLoadMutliStream = true;
```

Identifying the session and the bot takes four more fields: `sessionName`, `sessionPassword`, `userName` and `token`, the last of which carries the JWT. All six belong to `ZoomVideoSDKSessionContext`, as filled in by the Session Join Pattern example in the partner-built Zoom plugin of anthropics/knowledge-work-plugins.